**Q:** How high can `max_tokens` go for Claude batch requests? Someone mentioned 300,000, and I'd like that for a Go job translating whole manuscripts on Claude Sonnet 5.6.

**A:** The 300,000 figure is real, but it doesn't apply to that model. It comes from the beta `output-300k-2026-03-24`, which raises the `max_tokens` cap to 300,000 for Message Batches API requests on supported models. Claude Sonnet 5.6 and Claude Opus 5.6 are both outside the supported group.

With a model that does support it, the Claude Go SDK setup has two parts. Create the batch through `client.Beta.Messages.Batches` instead of `client.Messages.Batches`, and name the beta in the `Betas` field of `BetaMessageBatchNewParams`:

```go
Betas: []anthropic.AnthropicBeta{"output-300k-2026-03-24"},
```

The requests in that batch use the `Beta` types too, including `BetaMessageParam` for their messages.